A hobbyist follows an old tutorial to build a tabletop-game narrator for a chat server. The tutorial names `claude-3-haiku-20240307`, and swapping in two other Claude 3-generation names from forum posts doesn't make the Claude API calls succeed.

All three are Retired, the lifecycle state in which a model is no longer available and requests fail:

- `claude-3-haiku-20240307` was deprecated February 19, 2026, and retired April 20, 2026.
- `claude-3-5-haiku-20241022` was deprecated December 19, 2025, and retired February 19, 2026.
- `claude-3-7-sonnet-20250219` was deprecated October 28, 2025, and retired February 19, 2026.

The narrator needs a model listed as Active, such as `claude-haiku-5-5` or `claude-sonnet-5-6`. The retirement dates above apply to the Claude API and the other Anthropic-operated platforms; Amazon Bedrock and Claude Models on Google Cloud (Google managed) set their own.